**Q: How big is the Claude Enterprise Plugins API? I'm estimating the work for an internal wrapper.**

Plan for 18 endpoints, grouped into five resources:

| Resource | Endpoints | Purpose |
| --- | --- | --- |
| Plugins | 5 | List, upload, look up, choose the served version, delete |
| Plugin versions | 4 | List history, upload, look up, download files |
| Installation settings | 3 | Read, set, or remove who can use an organization-owned plugin |
| Shares | 1 | Read who a member shared their own plugin with |
| Plugin marketplaces | 5 | Find IDs, look up, set a default installation setting, validate content |

The first four resources sit under `/v1/organizations/plugins`, and marketplaces sit under `/v1/organizations/plugin_marketplaces`. Every endpoint requires an Enterprise Admin API key.